An organization webhook endpoint whose `state` is `"disabled"` may have been turned off by you or disabled automatically by Anthropic. The Claude API's beta `GET /v1/organizations/webhooks` listing, requested with `anthropic-beta: webhooks-2026-10-07`, reports Anthropic's explanation for an automatic disabling in the `disabled_reason` field. Endpoints that you disabled carry an empty string there, and so do enabled ones. An excerpt for an endpoint that you disabled looks like this:

```json
{
  "state": "disabled",
  "disabled_reason": ""
}
```